# Timeline: Twelve Grading Requests Against One Rubric on the Claude API

An essay-grading service sends twelve Claude API requests that share a long rubric and differ only in the essay. The rubric ends with a `cache_control` breakpoint, the marker that tells prompt caching how much of the prompt's prefix to store for reuse. Two schedules for the same work give different bills.

**Schedule A: everything at once**

1. All twelve requests leave together with an identical prefix.
2. Each looks for a cache entry. None is available, because an entry becomes readable only after the first response that creates it begins streaming.
3. The requests cannot read what the others are still writing, so all twelve pay full price.

**Schedule B: one, then eleven**

1. A single request goes out and writes the rubric to the cache.
2. Its first streamed token arrives. The entry is readable from this moment.
3. The service launches the other eleven immediately. It does not wait for the first essay's grade to finish, since the complete response is not the trigger.
4. The eleven read the entry that the first request just wrote.

For any fan-out of N requests over a shared prefix, Schedule B means sending 1 request, awaiting its first streamed token, and then firing the remaining N-1.

**A variation that defeats sharing**

Suppose the twelve calls come from parallel agents, and each agent assembles a slightly different prompt over the same rubric, perhaps by opening with its own name. Prompt caching is a prefix match on exact bytes, so the prompts no longer line up. Twelve workers then produce twelve separate cache writes, and no worker reads another's entry.